Wrapped in `<summary>` tags and running to about 1,300 characters, the blurb atop a crossword app's clue-editing instructions retells the whole history of the house style. Its author wonders whether to trim it or delete it.

Trimming is the only valid choice. In an Agent Skill (instructions packaged for Claude to discover and use), the `description` in the `SKILL.md` frontmatter is required and must be non-empty. It also has a ceiling of 1,024 characters and cannot contain XML tags, so the current blurb breaks two rules and a blank one would break another.

Validity is the minimum. Because the description is pre-loaded at startup along with the name, it should be specific, carry key terms, and cover both what the Skill does and when to use it:

```markdown
description: Edits crossword clues for house style and difficulty. Use when reviewing clues, anagram indicators or themed grids.
```